**The Linked status and the Linked customers list**

**Linked** is the status that the Claude Console's User profiles page displays on a customer's profile once the customer has a connection through Linked billing, the beta feature that bills Claude API requests to a customer's organization. Only members with the Admin role see this status. **Linked customers** is a second indicator: it is a list on the OAuth app's **Overview** tab, and it shows the customer together with the connection ID that the code exchange returned.